**Q: My Agent Skill updates dozens of PDF form fields in one go. Should it just apply the changes, or do I need some kind of safety check?**

Build in a check. A Skill should include validation or verification steps for critical operations, and feedback loops for quality-critical tasks.

The "plan-validate-execute" pattern fits your case: Claude first writes a structured plan, a script validates it, and only then are the changes applied. With an intermediate `changes.json` file, the workflow runs: analyze, create plan file, validate plan, execute, verify. Claude can iterate on the plan without touching the originals, and specific error messages from the validation script help it fix issues. The pattern suits batch operations, destructive changes, complex validation rules and high-stakes operations.